The Grafana (self-hosted) plugin lets a Claude Code user manage dashboards, datasources, alerting rules, incidents and on-call schedules directly from the editor. Requests are made in natural language. In this way the user can query Prometheus metrics and Loki logs, create and patch dashboards, manage contact points and deep-link to specific panels.